The backend of a dog-grooming reminder app supplies its own tokens to Claude through a custom function. Its developer now wants a shell script for one-off jobs and is looking for an `ant` flag that accepts the same function, or one that turns authentication off.

Neither exists. When the `ant` CLI uses Claude Models on Google Cloud (Anthropic managed), it always gets its token from Google's Application Default Credentials (ADC). The SDK client can take a token provider, a Google credentials object (except in Go), or a skip-authentication setting. The CLI takes none of the three.

The identity has to be arranged through ADC instead. On a workstation:

```bash
gcloud auth application-default login
gcloud auth application-default print-access-token
```

With a service account key file, set `GOOGLE_APPLICATION_CREDENTIALS` to its path. An API key, authentication token, profile, or Anthropic federation variable should be unset first.